**Q: How many AWS regions carry Claude's Messages API on Bedrock? And what does "In-region only" mean?**

The Messages API on Claude in Amazon Bedrock (`bedrock-mantle`) is available in 27 AWS regions. All 27 offer the Global endpoint type, which routes dynamically across available regions.

"In-region only" marks a region that also supports direct single-region routing, with no inference profile (the mechanism for routing across a geography) required. Seven regions have it:

- `us-east-1` (N. Virginia)
- `us-east-2` (Ohio)
- `us-west-2` (Oregon)
- `eu-west-1` (Ireland)
- `eu-north-1` (Stockholm)
- `ap-northeast-1` (Tokyo)
- `ap-southeast-4` (Melbourne)

The other 20 regions lack that marking, including `us-west-1` (N. California) and `ap-southeast-2` (Sydney).